# Decision Guide: Is This a Matter for the MCP Governance Working Group?

The Governance Working Group (WG) of the Model Context Protocol (MCP) project has firm limits. Find your situation below before you bring it to the group.

| Your situation | Who handles it | What the Governance WG does |
| - | - | - |
| You want to change the protocol. | The SEP process and the relevant spec-producing Working Group handle it. | It never owns specification sections, although it may sponsor a SEP that changes a governance process. |
| You want someone made a Maintainer or Core Maintainer. | Core Maintainers approve Maintainers, and Lead Maintainers appoint Core Maintainers. | It may recommend process improvements, but it does not pick people. |
| You have a question about how one SDK is governed. | The SDK Working Group owns per-SDK governance. | It coordinates with that group on where project-wide governance ends and per-SDK governance begins. |
| You want your group's meetings, priorities, or member coordination handled differently. | Your own Working Group or Interest Group runs those. | It sets only the shared framework: charter template, decision rights, and meeting requirements. |
| You have an individual Code of Conduct incident to report. | Whoever performs incident handling deals with it. | It does not receive, investigate, or adjudicate reports. |
| Two maintainers have a dispute outside the Code of Conduct. | The matter is explicitly out of the group's scope in charter v0.1. | It may later scope a possible escalation path, but claiming the role is not a candidate deliverable. |

Two flows do lead to the Governance WG. Interest Groups route their governance questions to it. In addition, once the Code of Conduct reporting and handling path is formalised, the body that handles incidents will share aggregated, anonymised trend reports with the WG to inform policy revision.